An infrastructure engineer at a catering company owns the tunnel but not the menu server behind it, which another team hasn't delivered. He needs a stand-in to test against.

The Docker Compose install of MCP tunnels on Claude Platform (research preview) offers an optional Python sample with one tool. He saves it as `mcp-tunnel/hello_server.py`:

```python
from mcp.server import MCPServer

mcp = MCPServer("hello-server")


@mcp.tool()
def hello(name: str = "world") -> str:
    """Say hello to someone."""
    return f"Hello, {name}!"


if __name__ == "__main__":
    mcp.run(transport="streamable-http", host="0.0.0.0", port=9000, stateless_http=True)
```

Next he appends a service to `docker-compose.yaml`:

```yaml
  hello-mcp:
    image: python:3.13-slim
    working_dir: /app
    volumes:
      - ./hello_server.py:/app/hello_server.py:ro
    command: sh -c "pip install --quiet mcp && python hello_server.py"
    restart: unless-stopped
```

The container installs `mcp`, then serves on port 9000. Under `routes` in the proxy config, `echo: http://hello-mcp:9000` targets it until the menu server's route replaces it.